Comparing `claude-haiku-5-5`, `claude-sonnet-5-6` and `claude-opus-5-6` from an existing OpenAI SDK test suite raises no question of model eligibility. All Claude models can be reached this way through the Messages API on the Claude API, using the feature named OpenAI SDK compatibility. Some request fields still depend on the model: Claude 4.7 and later models and Claude Mythos Preview return a 400 error for any `temperature` below 1. For the full feature set, including citations, PDF processing and prompt caching, Anthropic recommends the native Claude API.